Clean container logs did not satisfy the lead developer of a real-estate listings tool. He wanted proof that a request travels all the way from Claude to the machine under his desk and back. The quickstart for MCP tunnels, a research preview feature of Claude Platform, ends with that test.

He creates a session in the Claude Console with the tunnel attached under **MCP servers**, using **Subdomain** `echo` and **Path** `mcp`. Those values lead to the sample MCP server, which exposes a tool named `hello`. In the session he asks:

> Use the hello tool to greet tunnel.

The expected outcome is a tool call followed by its result. Seeing both verifies the tunnel end to end, with nothing listening on a public port. From there he can swap in his own MCP server.